# On-call runbook: automation alerts that trace back to January 7, 2027

Three Claude Platform changes were announced on January 7, 2027. Match the alert to the change before debugging your own code.

**Alert: the invite script stopped working.** Inviting members is one of the sensitive actions in a Claude Console organization, and on that date API keys lost the ability to perform sensitive actions by default. Move the script to an access token.

**No alert, but the invite script still runs on an API key.** Anthropic turned on a setting that lets API keys perform sensitive actions for most organizations whose keys had recently performed them, so that existing scripts kept working. Ask an admin to check that setting, since it also allows API keys to manage admins.

**Alert: an admin disappeared or has a different role.** The Admin API gained the ability to manage admins in most Claude Console organizations. Requests to remove an admin or change an admin's role used to fail and can succeed after this change. Look at any script that syncs members from another system and read what it sends for your admins.

**Alert: a member's plugin version doesn't match the newest one.** Git-synced updates to member-owned plugins became able to wait for their content scan, and the member stays on the version they already have in the meantime. Newest and served are therefore no longer interchangeable. Update Plugins API code that equates them.

**Alert: plugin update monitoring looks wrong.** The same change affects Plugins API code that searches a plugin's scan result for failed updates. That code needs updating as well.

The plugin change was released to organizations gradually, so one organization may show the new behavior while another doesn't yet. Fix both kinds of plugin code even if yours hasn't changed.